**Hearing what was deleted in Claude Code**

A screen-reader user who removes a word or a line in Claude Code can have the removed text announced, a feature that arrived in version 2.1.218. It applies to deletions made with `Ctrl+W`, `Ctrl+U`, `Ctrl+K`, `Option+Delete` and `Cmd+Backspace`. These announcements belong to one mode, the one selected with `--ax-screen-reader`.